**Organization-level Always ask for connector tools**

**Always ask** in **Organization settings > Connectors** (`claude.ai/admin-settings/connectors`) is the setting an Owner uses to make Claude ask before each use of a tool. It matters in Claude Tag because reviewing a result from a member's personal connector, a connector on their own claude.ai account, doesn't undo what Claude already did, such as creating a ticket. The setting applies wherever members use the connector in Claude, as well as in Slack.